A `ValueError` from the stream iterator in the Anthropic Python SDK means that streamed tool JSON was unparseable and the `tool_use` block never completed. No `tool_use_id` exists, so an error `tool_result` cannot be sent. The loop instead re-issues the same turn with `messages` untouched. A counter bounds this: it grows on each failure, triggers a re-raise above 2, and returns to 0 after a turn streams successfully.

```python
json_retries = 0
while True:
    try:
        with client.messages.stream(model="claude-opus-5-6", max_tokens=64000,
                                    tools=tools, messages=messages) as stream:
            for event in stream:
                pass
            response = stream.get_final_message()
        json_retries = 0
    except ValueError:
        json_retries += 1
        if json_retries > 2:
            raise
        continue
    break  # handle response here
```